**My Ruby app builds a report in memory. Must I write it to disk before `anthropic.files.upload` will take it?**

No temp file is needed. The `file:` parameter in the Anthropic Ruby SDK accepts raw contents directly, such as the result of `File.read("/path/to/file")`, and it accepts a `StringIO`, Ruby's in-memory IO object backed by a string. When you want to control the file name, the content type, or both, wrap the contents in `Anthropic::FilePart`.

```ruby
require "stringio"

anthropic = Anthropic::Client.new
report = "Weekly totals"

# A StringIO
anthropic.files.upload(file: StringIO.new(report))

# Contents with your own name and type
file = Anthropic::FilePart.new(report, filename: "report.txt", content_type: "text/plain")
file_metadata = anthropic.files.upload(file: file)

puts(file_metadata.id)
```